**The shortest model list for browser and desktop agents**

Only Opus, Sonnet and Haiku models appear on the shortest platform list for the browser and computer use SDK toolsets in Python and TypeScript. Claude Sonnet is there as 5.6, 5.5 and 5, Claude Haiku as 5.5, and Claude Opus as 5.5, 5 and 4.8. Anyone needing Claude Opus 5.6, a Claude Fable model or a Claude Mythos model on Foundry finds them under Microsoft Foundry (hosted on Anthropic) instead. The seven-model list, in beta via the Messages API, belongs to Microsoft Foundry (hosted on Azure).